**I run a small shop and have never made a website. If I use the WordPress plugin for Claude, do I have to plan out every page myself first?**

According to its listing in the Claude marketplace, the WordPress plugin starts from a description. You describe your business, portfolio or store in conversation, and the listing says you get a complete site tailored to your needs. A shop owner could open with one of the listing's suggested prompts, "Help me create a website for my business.", and then explain what the shop is. The plugin works with sites built on WordPress.com or through the Jetpack plugin.